"We were in the early program, so surely we're already approved," says the lead developer at a museum collections startup, who wants to bring Claude's link to the artifact catalog up to date. The assumption is wrong for MCP tunnels in Claude Enterprise: access granted for the research preview doesn't carry over.

The quickest way to find out is to open the existing research preview tunnel's page in **Organization settings > Tunnels** in claude.ai. When the organization has access, that page displays a **Beta** badge or a **Beta token**. When neither appears, the organization doesn't have access yet, and the developer asks the Anthropic account team for access to MCP tunnels. After that request is granted, the developer checks the page again to see which migration path applies. Meanwhile the preview tunnel keeps working.